A recruiter who codes a little has built a tool in which Claude summarizes job applications. Her prompt is a single long block where instructions, the job posting and the résumé run together, and her only method of improving it has been adding more sentences. She wants to know which established methods to learn instead.

The craft that she is looking for is prompt engineering, the set of best practices that help Claude understand exactly what is being asked and how to respond. Two of its named techniques are multishot prompting and structuring prompts with XML tags, and there are many other approaches besides these.

She starts with those two and applies them to the summary prompt. These techniques concern how a prompt is written; finding out whether the rewritten prompt performs well is the job of prompt evaluation, which tests it automatically.